**Q: I've run Express apps for years. For a remote MCP server, I'd create one `StreamableHTTPServerTransport` at startup and reuse it for all requests. Is that what the mcp-builder example does?**

It does the opposite. The example in the Node/TypeScript MCP guide of Anthropic's mcp-builder skill (anthropics/skills, for projects already on v1 of `@modelcontextprotocol/sdk`) creates a new transport inside the POST `/mcp` handler for each request. The guide describes this as stateless and says it prevents request ID collisions. The app uses `express.json()`, closes the transport when the response closes, connects the `McpServer` instance `server`, and then handles the request.

```typescript
const app = express();
app.use(express.json());

app.post('/mcp', async (req, res) => {
  const transport = new StreamableHTTPServerTransport({
    sessionIdGenerator: undefined,
    enableJsonResponse: true
  });
  res.on('close', () => transport.close());
  await server.connect(transport);
  await transport.handleRequest(req, res, req.body);
});
```